The Video SDK 5-Minute Preflight Runbook, a file of the partner-built Zoom plugin in Anthropic's `knowledge-work-plugins` repository, gives a required lifecycle order for Zoom Video SDK calls:

1. `createClient()`
2. `init()`
3. `join()`
4. `getMediaStream()`
5. `startAudio()` / `startVideo()`

The stream calls belong after `join()`. The runbook warns that calling stream APIs before `join()` causes silent failures, which is why it asks developers to confirm this order before deep debugging.